**I thought Idira's `jwt.token_ttl` was the only lifetime setting here. Is there something on the Anthropic side too?**

There is, because two tokens are involved. The trust domain's `jwt.token_ttl` in Idira Secure Workload Access (SWA) applies to the JWT-SVID, the identity token that SWA issues. It should be `3600` seconds or less, since by default Anthropic rejects JWT-SVIDs that last longer.

The Anthropic access token that your workload receives in exchange has its own control. Set `token_lifetime_seconds` on the Workload Identity Federation rule to limit how long those access tokens last:

```json
"token_lifetime_seconds": 600
```

That example value is 600 seconds, or ten minutes. The field isn't the only limit on the access token's lifetime.